Three choices define a call that creates an end customer's user profile on this Google Cloud offering: where, with which credentials, and through what route. The location is your own organization on the platform. The credentials come from Google Cloud, so leave API keys out. The route is either the organization-level base URL or the platform's SDK client in its newest version. These answers hold for Claude Models on Google Cloud (Anthropic managed), whereas the Google managed version creates profiles on another platform.